# Troubleshooting: a continue request on a message thread is rejected

**Setting.** You use Message Threads (beta, header `message-threads-2026-08-12`) on the Claude Messages API. A continue request sends only the new messages and points at an earlier response through `thread.previous_message_id`. It fails with a 400.

**First check: does the error have an `error_code`?**

Not every thread 400 has one. A missing code can mean the continue request is malformed. Two such cases are a `thread` object without `previous_message_id`, and a request that still includes `system` or `tools`. The `thread` field should look like this, with `system` and `tools` left out of the request entirely:

```json
"thread": {"type": "continue", "previous_message_id": "<previous response id>"}
```

**The code is `thread_already_continued`.**

Each response `id` can be continued once, and this one has been used. Look for a newer response in your records and continue from its `id`. If you never received the newer response, for example because a stream dropped, send the full conversation from your own copy in a new request with `"thread": {"type": "create"}`.

**The code is `thread_continue_in_flight`.**

A different request is continuing the thread right now. You have two options: let it finish and use the `id` of its response for your next continue request, or replay the whole conversation in a new create request.

**Did the failure cost anything?**

Both `thread_already_continued` and `thread_continue_in_flight` are returned before the model runs. No tokens were consumed, and the rejected request did not alter the thread.